# Deleting a File with the Claude API Files API

The Files API of the Claude API includes an operation called Delete File, which is listed in the beta API reference. A client calls it by sending an HTTP `DELETE` request to `/v1/files/{file_id}`.

**The path parameter.** The endpoint has exactly one path parameter, `file_id`. It is a string, and its value is the ID of the File that the caller wants removed. The ID replaces the `{file_id}` placeholder at the end of the URL.

**The headers.** Delete File lists three request headers, and each of them is optional:

| Header | Type |
|---|---|
| `anthropic-version` | string |
| `anthropic-beta` | array of AnthropicBeta values |
| `anthropic-workspace-id` | string |

**The return value.** The call answers with a `BetaDeletedFile` object, which has two fields. The `id` field is a string that holds the ID of the file that was deleted. The `type` field is optional and names the kind of deleted object. For file deletion, its value is always `"file_deleted"`, and that string is also the field's default.

A successful call has HTTP status 200 and a body of this shape:

```json
{
  "id": "file_011CNha8iCJcU1wXNR6q4V8w",
  "type": "file_deleted"
}
```

The file's ID therefore shows up on both sides of the exchange. It goes out in the URL as `file_id`, and it comes back in the response body under the shorter name `id`.